A marketing coordinator named Felipe wants Claude's output to match his company's look. The starter folder has been generated and is full of placeholder files, and he asks what comes first.

According to Step 4 of the skill-creator guide in the plugin-dev plugin (anthropics/claude-plugins-official), implementing a skill, which is a package of instructions and resources for Claude, begins with the reusable `scripts/`, `references/` and `assets/` files. This may require user input. The guide's example is a `brand-guidelines` skill, where the user may need to provide brand assets or templates to store in `assets/`, or documentation to store in `references/`. Felipe supplies both.

Cleanup is part of the same step. The initialization script creates example files in all three directories to demonstrate structure, but most skills won't need all of them. Example files and directories that the skill doesn't need should be deleted.